**Pull request description: add a Claude-generated response body**

**What this adds.** One call to `claude-opus-5-6` through the Anthropic Python SDK, using structured outputs, the Claude API feature that makes a response follow a JSON schema supplied in the request.

```python
from pydantic import BaseModel

client = Anthropic()


class Payload(BaseModel):
    message: str


class APIError(BaseModel):
    code: str
    detail: str


class Metadata(BaseModel):
    request_id: str


class APIResponse(BaseModel):
    status: str
    data: Payload
    errors: list[APIError] | None = None
    metadata: Metadata


response = client.messages.parse(
    model="claude-opus-5-6",
    max_tokens=1024,
    output_format=APIResponse,
    messages=[
        {
            "role": "user",
            "content": "Write an API response: request req_2abc3def has an invalid email.",
        }
    ],
)

print(response.parsed_output)
```

**Where to look first.** The flow has three steps. The body is declared as a Pydantic `BaseModel`, the request goes out through `client.messages.parse`, and the result is read from `response.parsed_output`. The `output_format` argument receives the class `APIResponse`, written without parentheses.

**How errors are modeled.** Each error is an `APIError` with two strings, `code` and `detail`. The top-level model declares `errors: list[APIError] | None = None`, which makes the field optional with a default of `None`. The other three fields have no default value.

**Model choice.** The ID `claude-opus-5-6` is fixed in this change. If we later want another 5-series model from the Opus, Sonnet or Haiku families, structured outputs are also supported on these:

- Opus: `claude-opus-5-5` and `claude-opus-5`
- Sonnet: `claude-sonnet-5-6`, `claude-sonnet-5-5` and `claude-sonnet-5`
- Haiku: `claude-haiku-5-5`

**Not included.** This change only prints the parsed result. Wiring it into the endpoint handler comes in a follow-up pull request.